Keeping a per-platform table of which Claude models can be traced is unnecessary work. Once an API is listed as traceable on a platform, every model is included, whether that platform is Microsoft Foundry, Amazon Bedrock, the Claude API or another supported one. The detail worth recording is the API, since the Messages API is listed on seven platforms and Managed Agents on three. Within each of those entries, OpenTelemetry tracing is available for all models.